Whether a case opens a topic, narrows a rule or serves as a counterexample is useful context before predicting what a professor will ask about it. Knowing who the professor is matters too, since professors differ in tone and focus. Along with the name and citation of the case and the class or subject area, these details are gathered in the first step of `/law-student:cold-call-prep`, a skill for law students in Anthropic's GitHub repository anthropics/claude-for-legal.